Stamping a trace ID on every HTTP request that a PHP application sends to the Claude API takes one small class with the Anthropic PHP SDK. Generate the ID with `bin2hex(random_bytes(8))`, attach it using `withHeader()`, and hand the changed request to `$next`. That logic belongs in the `handle()` method of a class implementing `Anthropic\Middleware`, passed to the client at construction.

```php
use Anthropic\Middleware;
use Psr\Http\Message\RequestInterface;
use Psr\Http\Message\ResponseInterface;

final class TracingMiddleware implements Middleware
{
    public function handle(RequestInterface $request, \Closure $next): ResponseInterface
    {
        return $next($request->withHeader('x-trace-id', bin2hex(random_bytes(8))));
    }
}

$client = new Client(requestOptions: ['middleware' => [new TracingMiddleware()]]);
```